Early in a cost search for a product-catalog translation service on the Claude API, an engineer deleted a mid-tier model at medium effort from the plan because it projected too expensive. Later runs produced better token measurements, and the old estimate now looks too high.

In an eval-driven search over model tiers and effort levels, pruning is calibrated deferral, not deletion. A cell is pruned on cost when it projects above c*, the cost of the incumbent passing cell. That verdict rests on a projection, and projections have missed both ways: about 2× optimistic in one measured program and 2.8× too high in another measured case.

A pruned cell is deferred and gets re-admitted if the projections recalibrate. The engineer restores the cell, projects it again from its token prices and an effort-matched token profile, and probes it if it lands under c*.